A demand letter or inbound item does not always become a matter, and a status draft for outside counsel is a periodic artifact, while matters themselves get tracked in the portfolio. Those differences in workflow explain why Anthropic's `litigation-legal` plugin (claude-for-legal repository) stores each kind in its own folder. Connections across folders are made by cross-links in a matter's `matter.md` file and by the field named `related_matters`.